**Could a page on an approved host bounce my agent to a blocked site and slip past the fetch rules?**

A redirect doesn't get around them. In Claude Managed Agents (beta header `managed-agents-2026-04-01`), when your organization sets allowed or blocked domains for web fetch on the Claude Console's Capabilities page, the URL given to `web_fetch` must pass both the organization's list and the agent's per-tool lists. Any URL that a redirect leads to faces the same check.

For example, imagine both sets of rules permit `docs.example.com`, and a link there forwards to `ads.example.com`, which the agent's `blocked_domains` names. The destination fails the check, even though the starting address was acceptable.